Pasting a fresh token into six separate cURL commands has become tedious for the lone backend developer of a museum audio-guide app. The commands link her Google Cloud bucket to Claude, and she wants one place to change the secret.

Her commands are Admin API requests for customer-owned storage, a part of the Enterprise Frontier Safeguards (EFS) beta on Claude Platform that holds a workspace's Sealed Safety Data in a bucket she owns. The pattern for cURL is to keep the access token in the `ANTHROPIC_AUTH_TOKEN` environment variable and send it as a bearer credential:

```bash
-H "authorization: Bearer $ANTHROPIC_AUTH_TOKEN" \
-H "anthropic-version: 2026-10-21" \
-H "anthropic-beta: efs-2026-10-01"
```

The token must have the `org:admin` scope and belong to an account with the admin role. It is short-lived, so after a 401 error she gets a new one and updates the variable once.